**Third-party plugin names are appearing in Claude Code metrics. Wasn't that redacted by default?**

*We've never set `OTEL_LOG_TOOL_DETAILS`, so I expected `plugin.name` to read "third-party". Now I see real names.*

That expectation is out of date. On the `claude_code.cost.usage` metric, `plugin.name` identifies the plugin that provides the active skill or subagent, or the plugin whose `$.model` call made the request; other requests don't have it. Official-marketplace names appear verbatim, and third-party names can become `"third-party"`.

From Claude Code v2.1.348, though, third-party plugins and their skills can be named verbatim in both `plugin.name` and `skill.name` when the variable is unset. To hide third-party names in both attributes, set it explicitly:

```bash
export OTEL_LOG_TOOL_DETAILS=0
```